**We want Claude to work on our repo's `main` branch inside a Managed Agents session. Where do the URL, token and branch go?**

All three belong in one entry of the `resources` array that you pass to `client.beta.sessions.create` in the TypeScript SDK. The entry's type is `github_repository`:

```typescript
const session = await client.beta.sessions.create({
  agent: { type: "agent", id: agent.id, version: agent.version },
  environment_id: environment.id,
  resources: [
    {
      type: "github_repository",
      url: "https://github.com/owner/repo",
      mount_path: "/workspace/repo",
      authorization_token: process.env.GITHUB_TOKEN,
      checkout: { type: "branch", name: "main" },
    },
  ],
});
```

`url` identifies the repository, and `mount_path` is the path where it's mounted. `authorization_token` carries your GitHub token, read here from the `GITHUB_TOKEN` environment variable. `checkout` selects the branch through `type: "branch"` and a `name`. The `agent` and `environment` objects come from earlier calls to `client.beta.agents.create` and `client.beta.environments.create`.